**Annotated terminal session: retiring a renamed Docker Compose install**

An administrator removes one added host from a Claude Enterprise MCP tunnel. The install was named `tunnel-east` and lives in `/opt/tunnel-east`. Removal instructions are written for the name `mcp-tunnel`, so `tunnel-east` takes its place in every step, and Docker Compose commands run in the install's deployment directory.

*On a host that stays, in its own directory, right after a test tool call:*

```bash
docker compose logs --since 2m mcp-proxy | grep "request completed"
```

She finds the line whose `request_host` is the connector's hostname. Its `status` is the MCP server's response. She sees `200` at the time of the request, and `202` would also mean the tunnel works. An earlier `401` came before sign-in, which is normal. No line, or any other status, would have sent her to find where the request failed.

*On the departing host:*

```bash
cd /opt/tunnel-east
docker compose stop tunnel-client && docker compose down
docker compose ls -a
```

The last command shows a second project from this directory, `east-old`. She stops it the same way, with `-p` after both uses of `docker compose`:

```bash
docker compose -p east-old stop tunnel-client && docker compose -p east-old down
```

She checks the host's schedule, since any daily renewal of this install has to come off it.

*After an Owner has finished the revocations:*

```bash
sudo rm -r /opt/tunnel-east/data
```

Deleting the credentials keeps a new install from using the certificate authority (CA) again. She types the full path to protect other directories named `data`, and she works on the departing install only. Had the CA been moved, she would first have confirmed it on the new first host. Backups of these credentials are deleted once no install uses the CA.